After a long night containing an intrusion, a responder named Aisha can't reconstruct when each file was collected, and two leads went unexplored because she had no spare hands. Anthropic's post "Preparing your security program for AI-accelerated offense" describes using a model as incident scribe and parallel investigator. During an active incident, the model can take contemporaneous notes, timestamp artifacts as they are collected, and pursue independent investigation tracks that the responder has not gotten to yet. Once the incident closes, it can draft the postmortem from the transcript. Anthropic calls this "the least glamorous application of frontier models to security work", and adds that it is probably the highest-impact one. In Aisha's case it would cover both the missing timeline and the leads she had to leave.